User profiles, a non-beta feature of the Claude API TypeScript SDK, have three calls under the `client.userProfiles` namespace. `client.userProfiles.create(...)` makes a profile, `client.userProfiles.retrieve(id)` fetches one by its id, and `client.userProfiles.list()` lists them. The profile id that comes back is then used on message requests, in the `user_profile_id` parameter of `client.messages.create`.

```typescript
const response = await client.messages.create({
  model: "claude-opus-5-6",
  max_tokens: 16000,
  user_profile_id: profileId, // id returned for the profile
  messages: [{ role: "user", content: "Suggest a name for my bakery." }],
});
```